**How to choose a workspace for 30-day retention with Claude Opus 5.6**

Claude Opus 5.6 is a Covered Model, which means that it requires 30-day data retention unless the organization qualifies to use it with zero data retention. A legacy zero data retention (Legacy ZDR) arrangement doesn't guarantee that qualification, because only some Legacy ZDR organizations are eligible for this model. An organization with Legacy ZDR can still reach the model on the Claude API by turning on retention for one workspace, while its other workspaces keep Legacy ZDR.

1. Pick the workspace. The default workspace receives more traffic than its name suggests: some apps let people sign in with a Claude Console account without choosing a workspace, and their requests fall back to the default one. Retention enabled there covers those requests too. To keep them unretained, choose a different workspace.
2. Open `platform.claude.com/data-controls/retention` in the Claude Console and select the workspace from the dropdown menu. If the Console says that the default workspace's retention is managed at the organization level, switch to another workspace.
3. Select **Standard data retention**, click **Save**, and accept the terms in the confirmation dialog. Retention turns on only after acceptance, and it then applies to the workspace's requests to every model.
4. Reload the page and confirm the selection.

Organizations that use Claude through a cloud provider have a similar starting position. They ask their account team whether Claude Opus 5.6 can be used there with zero data retention, and they use 30-day retention unless Anthropic has confirmed eligibility. On Amazon Bedrock, AWS can also give that confirmation. The enablement steps for retention on Amazon Bedrock and Google Cloud's Agent Platform are in each platform's own documentation.